Complaints say a yoga studio's class calendar looks broken on some iPhones. The developer's idea is to have an agent load the page in three browser engines and compare screenshots.

Only part of that plan works with what Claude Managed Agents (beta) cloud sandboxes pre-install. The browser that Playwright, the browser automation library, uses there is Chromium. Firefox and WebKit are not installed, so the pre-installed setup can show how the calendar renders in Chromium but not in the other two engines.

Chromium lives at `/opt/pw-browsers/chromium` and is not on `PATH`, which means typing its name in the shell won't find it. The pre-installed Playwright packages locate it on their own through `PLAYWRIGHT_BROWSERS_PATH`. These facts cover `cloud` environments; in a self-hosted sandbox, the browsers are whatever your worker provides.